`append_messages()` and `set_messages_params()` both alter the state of the Python tool runner, the beta helper in the Claude SDK that automates tool loops, but their effects differ. Calling `append_messages()` in the loop flags the history as managed by you, so the runner skips its automatic append for that iteration. Calling `set_messages_params()` changes request parameters only, and the runner goes on appending the assistant message and tool result:

```python
for message in runner:
    runner.set_messages_params(lambda params: {**params, "max_tokens": 2048})
```